**Other lead tools brag about handing me hundreds of names. Why does grow-pipeline give me a much shorter list?**

The short list is deliberate. The grow-pipeline skill in Anthropic's small-business plugin tells Claude not to pad the prospect list, reasoning that forty researched rows the owner will actually call beat five hundred scraped ones the owner bounces off. Its list-building step, run by the `lead-finder` skill, aims for 40 to 60 ranked companies, each with a named person and a reason to call. The test the skill applies is whether the owner will really work the rows, so Claude is told not to add names to inflate the count.